After switching his listing to show only one folder level, Rahul saw his parser crash. He develops software for a recipe publisher, and his code assumed that every returned entry was a document with an ID.

The response shape of List Memories explains the crash. This beta Claude API endpoint lists the contents of a memory store and returns one page of results in its `data` array. An item there is either a `memory` object, meaning a text document at a path, or a `memory_prefix` rollup marker standing for deeper memories. Markers appear when the `depth` query parameter was set, and they have no ID. Rahul branches on each item's `type`:

```json
{ "type": "memory_prefix", "path": "/projects/foo/" }
```

Items arrive in a stable order that the server defines, so he sorts them himself if his interface needs a particular order.